# How to change a setting for a Claude Code cloud session

A Claude Code cloud session works from a fresh clone in a cloud environment, so editing files on your laptop is usually the wrong move. Follow these steps instead.

1. **Rule out your personal files.** Edits to `~/.claude/settings.json` (user settings) or `.claude/settings.local.json` (project local settings) will not show up in the cloud. Both files stay on your machine, the local one is absent from the clone, and the cloud environment reads neither of your copies.

2. **Know what `/config` does in the browser.** Typing `/config` at claude.ai/code opens **Settings > Code**.

3. **Set an environment variable on the environment.** This is the standard route for changing a setting in a cloud session: define the variable on the cloud environment that the session runs in.

4. **Or commit the key, if the session reads the shared file.** The shared project settings file, `.claude/settings.json`, is read when a cloud session started with exactly one repository and no repository has been added to it since. For those sessions, add the key to the file and commit it:

```bash
git add .claude/settings.json
git commit -m "Share setting with cloud sessions"
```

Check the session type before relying on step 4. Certain sessions load only part of `.claude/settings.json`, among them the cloud threads of a project, so a committed key may not apply there.